**404 on a Managed Agents thread stream URL from curl. The thread definitely exists. Ideas?**

Look at your headers. A 404 on a Claude Managed Agents stream URL has two kinds of cause: the path or an ID is wrong, or the request carries no managed-agents beta header. The thread endpoints are beta-gated, which means that without the header they don't exist, and you get a 404 even for a real thread.

If the header is present, compare your URL with the two valid stream paths. The session-level stream is `GET /v1/sessions/{id}/events/stream`, and a thread's stream is `GET /v1/sessions/{sid}/threads/{tid}/stream`. Confirm the session ID and thread ID as well; `GET /v1/sessions/{sid}/threads` lists the session's threads.